**Why a content filter must scan the whole conversation**

An LLM gateway that examines only the latest message can let previously refused content through, because a refused message stays in a Claude Desktop on 3P conversation and travels with each subsequent request. It goes away once the user starts a new task or session, edits the message in the Claude tab, or chooses **Rewind** in Code. Check the full conversation on every request. This is how refusals with the `dlp_request_denied` error code behave; the session does not repeat the refused request itself.